**Q: Once Claude finishes researching something with `/customer-research`, does the work just vanish into the chat?**

It isn't meant to. The `/customer-research` skill, part of Anthropic's customer-support plugin in the knowledge-work-plugins repository, closes its workflow with a step called Knowledge Capture. After the research is complete, the skill tells Claude to suggest keeping the findings, with offers such as "Should I save these findings to your knowledge base for future reference?", "Want me to create a FAQ entry based on this research?" and "This might be worth documenting — should I draft a runbook entry?" These are offers put to the user. The stated purpose is to build institutional knowledge and cut down on teammates researching the same question twice.